**Q: I'm a freelance illustrator looking through Claude Academy. Does any of it help me look at how I work, not just at the tools?**

Yes. The Claude Academy course "AI Fluency for Creative Work" has a lesson on Description and Discernment whose subject is your own creative practice. It includes a 9-minute video titled "Description and Discernment for Your Practice". Description here means putting into words what you do, how you do it, and how you work. Discernment means evaluating work against the explicit standards that you build from that description. Besides the video, the lesson has an exercise called the Practice Articulation Workbook and a reflection that asks which layer of your practice was hardest to articulate.